If Claude cannot use a Jira delete tool or a project-administration tool through the Atlassian connector, one explanation is the default: those tools are off unless the organization admin enables them. More generally, the set of read, write and delete operations open to Claude in Atlassian apps is an admin's decision, and the place where it is controlled is the admin's Rovo MCP server settings.